`updateCostBasisStrategyByDate` is the TRES Finance GraphQL mutation that changes an organization's cost basis strategy. It takes `defaultStrategy` and `strategyPeriods` and returns `success` and `message`. Every strategy period carries a `startDate`, an `endDate` and a `strategy`, with the dates written as timestamps such as "2024-01-01T00:00:00Z". The tres-cost-basis skill in the TRES Finance plugin for Claude Code uses it in this form:

```graphql
mutation UpdateCostBasisStrategyByDate(
  $defaultStrategy: CostBasisStrategy!,
  $strategyPeriods: [CBStrategyPeriodInput]!
) {
  updateCostBasisStrategyByDate(
    defaultStrategy: $defaultStrategy,
    strategyPeriods: $strategyPeriods
  ) {
    success
    message
  }
}
```